**If I run the review-pr command from the Claude Cookbooks repo, it's supposed to ask me before it puts anything on GitHub, isn't it? I don't want a surprise approval on someone's PR.**

Yes. The `review-pr` slash command in anthropics/claude-cookbooks tells Claude to stop after presenting the review and use the AskUserQuestion tool to put two questions to you. One is whether you want the review posted to GitHub at all. The other is which review action to take: APPROVE, REQUEST_CHANGES or COMMENT. The posting step is conditional on your answer, so under these instructions the review goes to GitHub only if you confirm.